Backfill does not apply to per-organization copies in the Compliance API Activity Feed. The feed records sign-ins, sign-outs, failed sign-ins, and security setting changes once for the parent organization and adds a copy for each linked organization affected, but it does not go back and create copies for older events. Any activity dated before December 2026 has none. A key restricted to one organization, which is the key that reads copies, finds no copied entries for that earlier period.